**Where does a candidate stand? Can the Greenhouse plugin tell me that quickly?**

The `candidate-status` skill in the Greenhouse plugin for Claude is built for this question. It locates the candidate across Greenhouse applications and reports the req (the job requisition), the status, and the stage as "k of n", meaning the candidate's position in the full sequence of stages. You also get the days since activity, the scorecards that are in, and those started but not submitted. Finally, it tells you what is next, whom to ask, and the next interview.